**Q: My understanding is that the Convex connector can pull just one part of the Convex setup guide into Claude, without fetching the whole thing. Correct?**

That's correct. The Convex connector in the Claude marketplace has a tool called `get_runbook`, which reads the Convex runbook. It can retrieve either the complete setup guide or a specific section of it, so both the full read and the narrower lookup are available. `get_runbook` is one of the connector's four tools, alongside `start_convex_app`, `add_convex_to_existing_project` and `get_convex_scaling_guidance`. As with those three, its output is instructions and reference material, and it does not carry out any of the setup that the runbook describes.